**Keeping the signature of a streamed thinking block**

A client that rebuilds Claude's `thinking` blocks from a Messages API stream has to store each block's `signature` along with it. This holds even under `display: "omitted"`, when the block's streamed thinking text is empty, just as it does under `display: "summarized"`. The value comes at the end of the block's deltas, in the final one, whose type is `signature_delta`.